**Claude Science desktop app hits an error. Does anything get sent out, and what's in it?**

Yes, unless reporting is disabled on the device. The app sends an error report to the error-reporting service that Anthropic uses. The report identifies the type of error and the place in Claude Science's own code where it happened. It also lists the app version, the runtime version, the operating system version, and the most recent of the app's telemetry events, which are usage counts and timings. Each report is redacted on the member's computer first. This applies to the standalone desktop app, now closed: access ended on December 16, 2026 (January 8, 2027 for Enterprise), and Claude Science is now in Claude.